"Claude for Financial Services: Putting agents to work" is an Anthropic webinar available on demand. Anthropic describes it as a practitioner's session on Claude capabilities specifically for financial services. The session shows Claude taking on analyst- and operations-grade work, the kind that fills a practitioner's day. It also walks through how to deploy an agent against common workflows, with that agent wired into the data and tools the team already uses.